**`npm test` passes for the Redis session store example even though Redis isn't running. How do I test it against the real thing?**

That result is expected, because `npm test` runs mock-backed unit tests that need no Redis. The reference Redis adapter for the Claude Agent SDK for TypeScript, which keeps session transcripts in Redis, has separate live conformance tests gated on the `SESSION_STORE_REDIS_URL` environment variable. Start a Redis container, install dependencies in `examples/session-stores/redis`, and run the `test:live` script:

```bash
docker run -d -p 6379:6379 redis:7-alpine
cd examples/session-stores/redis
npm install
SESSION_STORE_REDIS_URL=redis://localhost:6379/0 npm run test:live
```

The conformance suite proves correctness, not resilience. The adapter is reference code that isn't maintained for production, so load-test it at your expected throughput before relying on it.